Whether an organization can hold its own encryption key alongside zero data retention depends on the product. On Claude Platform, a single workspace can't have both a customer-managed key and legacy zero data retention (Legacy ZDR). An organization on Claude Enterprise has a supported pairing: customer-managed encryption keys (CMEK) used together with Claude Code zero data retention, known as Claude Code ZDR.